**Labeling log lines in a genealogy app**

A family-history app has Claude page through online parish-record indexes. Its developer tags every outgoing Claude call in the logs with the data handling terms that describe it, and she needs a rule for recognizing the calls that drive a web browser.

The browser use tool's terms name one applicable endpoint: `/v1/messages` with the `browser` toolset. Her rule matches a Messages API request to that path whose `tools` array holds this entry, which has no `name`:

```json
{"type": "browser_toolset_20260801"}
```

Two terms go on the tag. Such a request is eligible for zero data retention, with restrictions that apply to Covered Models. It is also not covered under HIPAA readiness, although the API does not block it. Matching on the path alone is too broad for this tag, since the toolset is part of the definition.